# Traced Example: The Travel Agent's Disappearing Budget Note

A trip-planning agent on the Claude API reminds the model of the remaining trip budget during tool rounds. It uses a model with preserved thinking, so replayed `thinking` blocks are checked against the history before them.

**Request 4** adds a text block to the user turn: `<reminder>Budget left: 900</reminder>`.

**Request 5** runs a regex that deletes old reminder tags and adds a new note. The diff script `prefix_diff.py` prints `messages[i] (user) content[j] (text) removed`. Injecting a block and deleting it one request later, or inserting one after the fact, falls under the patterns `reminder_stripped`, `history_block_stripped` and `block_inserted`, with kinds `blocks_removed` or `blocks_inserted`.

**First repair.** The team removes the regex and chooses between two append-only forms. With the beta, the note becomes a turn-scoped system message carrying `clear_at: "next_user_message"`, appended after the tool results. Without the beta, it is a text block that follows the `tool_result` blocks. In both forms every earlier copy stays where it was. For traffic on Claude Sonnet 5.5, the team does not send either form after every tool result.

**A second break.** The team picks the system message, and conversations reloaded from the database now show `messages[i] (system) removed`. The table keeps only user and assistant rows. Dropping several mid-conversation `role: "system"` messages is `system_blocks_stripped`, the same fault seen when a sub-agent transcript is replayed without them. Regenerating one in place would be `system_block_rerendered`, printed as `messages[i] (system) changed`.

**Second repair.** System messages are saved with the transcript and replayed verbatim.